A team building a furniture catalog generator uploads files, counts tokens, and submits nightly batches to the Claude API. Some jobs authenticate with API keys and others with short-lived tokens. The team wants everything limited to its office and cloud networks and needs to know which calls a network restriction would catch.

In a Claude Platform organization, the beta IP allowlist, a list of trusted IP ranges, restricts access to the Claude Console UI and covers six groups of Claude API endpoints: Messages, Message Batches, Token counting, Models, Files, and Skills. Coverage is the same whether the caller presents an API key or a token from Workload Identity Federation, which uses short-lived tokens in place of keys. The upload service, the batch job, and staff who open the Console all need their public addresses on the list.